**The token endpoint's two outcomes for a workload authorization grant**

Your token endpoint, on receiving a workload authorization grant from Claude Managed Agents (a beta JWT sent in the `assertion` parameter), ends in one of two results. When every verification check passes, it issues a bearer token and restricts that token's audience to the `resource` value in the request, such as `https://mcp.example.com/mcp`. When even one check fails, it answers with a standard OAuth error; `invalid_grant` and `invalid_scope` are examples.